**Repository web address argument for `/ship` and `/steward`**

Your repository's web address, passed as an argument to Claude Code's `/ship` or `/steward`, connects a self-hosted GitLab or Bitbucket server. Both commands accept it. Claude Code reads and writes through the server's web API and can send that API your sign-in, and for a self-hosted server you're asked before it's sent. GitLab and Bitbucket need Claude Code v2.1.348 or later.